The Close MCP server, the Model Context Protocol connection between Claude and Close CRM, treats writing data as optional. Its Claude marketplace listing describes two levels of write access that a user can allow during setup. Safe writes are the narrower level, and creating a lead is the example given. Full writes are the broader level, with editing and deleting as the examples.